A Workspace may be limited to `internal` storage because External Storage can't be used with it. When the Claude API's beta Create Workspace call turns a request down on those grounds, the explanation is in the `message` of the error. The storage choices concerned live under `inference_data_privacy`, which needs the `efs-2026-10-01` beta header value. The response status is 400, and the value at `error.details.error_code` is `external_storage_not_available`.